After finishing "Try It Out: Steerability" in Claude Academy's "AI Capabilities and Limitations" course, a learner has two lessons left before the quiz. One is "When Properties Collide", and the one after it is "Next Steps". Both sit in the section that wraps up the course, which is titled "Putting it all together and next steps".